Deletions made since the backup have to be done a second time, and an agent whose MCP server access had been stopped has to be stopped once more. These duties fall on operators who roll self-hosted Claude Managed Agents back to a release with workload authorization grants (beta, which issue per-agent OAuth access tokens). The event that triggers both of them is a restore.